A public IP address is the fix when telemetry from Claude for M365, the Claude add-ins for Excel, PowerPoint, Word, and Outlook, fails to reach an OpenTelemetry collector on a private IP address. Either the collector itself or a relay that forwards to it can sit at the public address. A firewall can still limit who reaches it, and it should require the authentication header configured in the `otlp_headers` setting.